**MDM only keys and the Claude Desktop bootstrap server**

**MDM only** is the label for a small set of Claude Desktop configuration keys that the app reads from the device alone. If a bootstrap server, the organization's endpoint for per-user configuration, includes them in its response, the app ignores them. The set includes `bootstrapUrl`, `bootstrapOidc`, `bootstrapHeaders`, `bootstrapHeadersHelper`, `bootstrapEnabled`, and `trustBootstrapDelivery`. These six tell the app which bootstrap server to use, how to sign in to it, and whether to trust it, so the server can't change them.